A cap on metered spend that is configured for exactly one scope and one period is called a spend limit in the Claude API's beta organization endpoints. A daily cap for a single user is one example: the user is the scope, and `"daily"` is the period. The API represents such a cap as a `BetaSpendLimit` object, which a client can fetch by ID with `GET /v1/organizations/spend_limits/{spend_limit_id}`.